To choose a model for a chemistry homework helper, a developer writes a script that sends identical requests to Claude Opus 5.5 and Claude Sonnet 5.5, changing only the model name. A colleague asks whether both were working equally hard, and the script has no answer.

They were at different settings. Effort on the Claude Platform is a level chosen per request that exchanges cost for intelligence, and its default differs between models: Claude Opus 5.5 defaults to `medium`, while Claude Sonnet 5.5 defaults to `high`. With effort unset, the script compared Claude Opus 5.5 at `medium` against Claude Sonnet 5.5 at `high`.

The developer should set the effort level explicitly on every test request, record it beside each result, and compare on cost per completed task. Running Claude Opus 5.5 at both `medium` and `high` shows how much of any gap comes from effort.